A clean summary table, with columns grouped into dimensions, metrics, dates and IDs, is the form in which a dataset's profile should reach the user. The profile also reports on the table as a whole: how many rows it has in total, how many columns and of which types, the min/max range covered by its date columns, and its approximate size, the last only if available from metadata. The skill that specifies this is `/explore-data`, in the data plugin of Anthropic's knowledge-work-plugins GitHub repository.